**`Task` and `AgentDefinition` in the Claude Agent SDK (Python)**

`Task` is a tool and `AgentDefinition` is a pattern in the Claude Agent SDK for Python, and together they make sub-agents a built-in primitive. A sub-agent is a worker that a main agent hands a job to. The developer describes it with `AgentDefinition`, and the main agent starts it by calling `Task`. Neither of the two exists in the raw Messages API, so anyone working at that level has to build an equivalent themselves.